**Q: For signing in with Claude, does the client secret go in an Authorization header, or next to the client assertion fields?**

Neither. Put it in the request body as the `client_secret` field. HTTP Basic authentication isn't supported, so a secret sent that way doesn't work. The secret also takes the place of the assertion fields instead of joining them. A confidential client (an OAuth app with a back end) sends one of these sets:

* **Client secret:** `client_secret`
* **Signed JWT:** `client_assertion_type` and `client_assertion`

When your back end authenticates with a secret, leave both `client_assertion_type` and `client_assertion` out of the body. These parameters belong to a Beta Service and can change during the beta.